Someone looking for report endpoints in the Zoom Contact Center API will find them split between two groups, 18 operations altogether. Eleven belong to the tag called Reports V2 (CX Analytics), and the other seven belong to the tag called Reports (Legacy Reports). Both groups are listed with these counts in the tag index of `contact-center.md`, the Contact Center reference bundled with the Zoom plugin for Claude.